**I want separate alerts for "grew too fast" and "used too much" on the Claude Messages API. Surely the two have different error types?**

They don't. A 429 caused by a ramp limit, the cap on how fast your organization's token usage on a model can grow, has the error type `rate_limit_error`, exactly like an ordinary rate limit error. The distinguishing field on the Messages API is `error.details.error_code`, which is `ramp_limit_exceeded` for a ramp limit.

This Python function checks a parsed error response body for that value:

```python
def is_ramp_limit(body: dict) -> bool:
    details = body.get("error", {}).get("details") or {}
    return details.get("error_code") == "ramp_limit_exceeded"
```

Send responses where it returns `True` to your "grew too fast" alert.